**Q: My coworker says she shared a skill with me in Claude, but nothing seems different. Do I have to do something?**

Usually, yes. On Claude Team and Enterprise plans, a skill (a package of specialized knowledge or a workflow that Claude can use) normally stays off after a colleague shares it with you directly. Open your skills list, look in the **Shared with you** section, find the skill and toggle it on. The exception is Enterprise, where some shared skills arrive already turned on.

Enabling it doesn't commit you to anything. You can toggle the skill off again at any time, or delete it from your list entirely if you don't want it. Review the skill's files before you enable it, even though it came from a colleague.